**Handing a tool's output back to Claude**

Suppose Claude Sonnet 5.5 asked for Berlin's weather and your Python function returned `{'temperature': 60, 'condition': 'Foggy'}`. The Claude API expects that data in a new user turn, tagged so that Claude can match it to the request it made. The match comes from copying the `id` of the `tool_use` block (Claude's tool request, found in `response.content`) into `tool_use_id`. The element that wraps the data has the type `tool_result`.

```python
import json

tool_use_blocks = [b for b in response.content if b.type == "tool_use"]
tool_block = tool_use_blocks[0]
tool_result = {"temperature": 60, "condition": "Foggy"}

turn = {"role": "user", "content": [{
    "type": "tool_result",
    "tool_use_id": tool_block.id,
    "content": json.dumps(tool_result),
}]}
```